**Cleaning up a Ruby script after moving to Anthropic's Ruby SDK v2. The SDK fills in `type` now, so I plan to strip it from my event hashes. Good idea?**

Leave it in. Ruby SDK v2 (Claude API version 2026-10-21) turned required fields with only one possible value into constants, and the new default for `type:` applies when you build a model instance. Requests written as plain hashes did not change, so a beta Managed Agents event still needs `type` on the event and on each content block inside it:

```ruby
client.beta.sessions.events.send_(
  session.id,
  events: [{type: "user.message", content: [{type: "text", text: "Hello Claude!"}]}]
)
```

PHP follows the same rule. A request written as an array is unchanged in the PHP SDK for that API version and still needs its `'type'` key.